# Upgrade checklist for operators: Claude Code 2.1.353

Claude Code 2.1.353 was released on December 18, 2026. Work through these items if you maintain runners, hooks, plugins or servers for others.

- [ ] **Self-hosted runner (breaking change).** Git reads made without workspace trust were changed to fail on a split index. They also refuse to search submodules. To undo the split index, run:

  ```bash
  git update-index --no-split-index
  ```

- [ ] **Old servers, before January 4, 2027.** For Claude Code on the web, the release deprecated connections from cloud sessions to servers that support only DSA or the original Diffie-Hellman. Those connections end on or after that date, so update the servers by then.

- [ ] **`mcp_tool` hooks.** If the hook's MCP server loses its connection or session, the hook blocks the action it guards in some cases. Add `"onFailure": "continue"` to any hook whose action should proceed regardless.

- [ ] **Built-in plugins.** `claude plugin disable --all` was changed to leave alone the built-in plugins that are on by default. Where an earlier run switched one off, restore it:

  ```bash
  claude plugin enable cc-plugin-<name>@builtin
  ```

- [ ] **Native installs, from January 6, 2027.** When a release channel moves back to a release before 2.1.353, native installs keep their current version. The older release remains available through `claude install <version>`.